**Q: A pile of 4,000 scores sounds hard for a rep to use. How did Anthropic's Travis Bryant get his Claude Cowork scoring results in front of sellers?**

He asked Claude Cowork to build an interactive dashboard from the results. Each account executive (AE) clicks into their territory's pie slice and sees their accounts ranked by score, along with the rationale generated for each scoring dimension. Hovering over an account surfaces potential use cases and comparable case studies for prospecting. Bryant, who runs US mid-market go-to-market at Anthropic, says the dashboard "turned the scores from a data exercise into a working sales tool."